One state change on a Claude Managed Agents (beta) memory store, the persistent cross-session memory container, has no way back. A team that might want agents to write to the store again next quarter, or might want to attach it to a new session, should not make this change, since both abilities end for good. What remains afterward is API access for reading, deleting and redacting. The state is archived, and a store enters it through ArchiveMemoryStore, `POST /v1/memory_stores/{memory_store_id}/archive`, which has no unarchive counterpart.